A single policy flag or a burned-out audience can bring down an entire ad account when one campaign supplies most of its results. The threshold for that fragility is more than 70% of results coming from the top campaign. Anthropic's Small Business plugin gives this figure in the diagnostics reference of its ad-manager skill, which advises checking the top campaign's share of results when reading an account.